**Pairing session: two people editing one Managed Agents memory**

Priya and Tomás were building an internal editor for a Claude Managed Agents memory store, the workspace-scoped memory that outlasts individual sessions. Each memory in it is a text document. They called the beta HTTP API with `anthropic-beta: agent-memory-2026-07-22`.

Tomás opened with the load step. "When someone clicks a document, do I have to ask for the text explicitly?"

"Not for a single read," Priya said. "GetMemory, which is `GET /v1/memory_stores/{memory_store_id}/memories/{memory_id}` or `retrieve` in the SDK, defaults to `view="full"`, so `content` arrives anyway."

"And if a colleague saves a change while my tab is open?"

Priya typed out the UpdateMemory request:

```http
POST /v1/memory_stores/{memory_store_id}/memories/{memory_id}

{
  "content": "Edited text",
  "precondition": {"type": "content_sha256", "content_sha256": "<hash of the text you loaded>"}
}
```

"The `precondition` is optional, but with it a stale hash gets `409` `memory_precondition_failed_error` instead of a write. Update is the only call that takes it. Create won't."

"So any `409` means someone edited the document."

"No, check the error type. `memory_precondition_failed_error` is the hash mismatch on an update. `memory_path_conflict_error` is the other `409`, and it comes from creating a memory at a path that's already in use. The editor should show a different message for each."

Tomás began copying the `precondition` object into the delete handler, and Priya stopped him. DeleteMemory, `DELETE /v1/memory_stores/{memory_store_id}/memories/{memory_id}`, has its own optional hash parameter, named `expected_content_sha256`.